**No "Eligibility list version" control versus no matching version: same fix?**

*Claude Console, marking customers for Enterprise Frontier Safeguards (EFS). Our internal notes lump both problems together. Correct?*

They need different fixes. When the **Eligibility list version** control itself is missing, the Console can't record that a customer matched the EFS eligibility list. For a customer you found on the list, mark them with the API.

When the control is there but the version you matched against doesn't appear under it, first match the customer against the newest eligibility list. The Console has no download for the list, so get it with the API, or from your Anthropic account team as a CSV file if you can't use the API.